One secret sits in the team password manager at a bike-share operator, and every script and every engineer working on the fleet-rebalancing agents copies it from there. The team would rather have each caller show up as itself.

That secret is the server API key, the single shared key that a self-hosted Claude Managed Agents server accepts by default. Single sign-on adds a second way in: a person or a service presents a token issued by the company's OpenID Connect (OIDC) identity provider. The server looks at the groups inside the token and assigns the caller a role from them.

Turning this on doesn't retire the shared key. The server API key remains valid and acts as an administrator credential, so any script still holding it keeps administrator access alongside the token-based callers.